A mobile developer sees "MS-12" in a teammate's chat message and wants the details of that milestone. She wonders whether she must first dig up some other identifier before Claude can fetch it from TestDino.

She does not need to. In the TestDino release tools, the `releaseId` parameter, which identifies a single release, accepts either the internal ID or a counter-style ID like `MS-12`. The testdino-releases skill in the TestDino plugin lists this among its important details and repeats it in its description. She can write "show details for release MS-12", one of the skill's own example requests. Because she already has a specific `releaseId`, the skill's flow points Claude to `get_release`. A colleague who holds the internal ID instead can supply that value in the same parameter.